**How to move a JSON schema into an `output_config` that already sets `effort` (`anthropic` Python SDK 1.x)**

Some 0.x code passes two output-related arguments on one call: `output_config`, carrying a setting such as `effort`, and `output_format`, carrying a raw JSON schema dict for structured output. On 1.x the two have to become one argument.

1. Find the call. This one targets `beta.messages.create()`, which has no `output_format` parameter in 1.x. The same holds for `beta.messages.count_tokens()` and for batch request params.

```python
client.beta.messages.create(
    ...,
    output_config={"effort": effort},
    output_format={"type": "json_schema", "schema": Ticket.model_json_schema()},
)
```

2. Add the schema dict to the existing `output_config` under the key `"format"`, and remove `output_format`.

```python
client.beta.messages.create(
    ...,
    output_config={
        "effort": effort,
        "format": {"type": "json_schema", "schema": Ticket.model_json_schema()},
    },
)
```

3. Compare the keys before and after. Overwriting the argument with `output_config={"format": {...}}` would drop `effort` from the request, so the edit is a merge and never a replacement.

4. Consider whether a raw schema is needed at all. Here the dict is generated from a Pydantic model, `Ticket`, and the SDK's helpers can take that class directly:

```python
client.beta.messages.parse(..., output_format=Ticket)
```

This is usually the better form. `output_format=SomeModel` works on `parse()`, `stream()`, `tool_runner()` and the non-beta `messages.count_tokens()`, provided the value is a type. It does not extend to `beta.messages.count_tokens()`, which only ever accepted the dict form, so a beta token count for the same request still sends the schema in `output_config`.